A bike-share prototype quits listening the first time its agent pauses, leaving dock-availability questions unanswered. In Claude Managed Agents (beta), the pause event `session.status_idle` can carry the stop reason `requires_action`, which means tool calls are still pending. A Python loop should exit only on other reasons. Here `answer_call` is your function for sending confirmations and results:

```python
with client.beta.sessions.events.stream(session.id) as stream:
    for event in stream:
        match event.type:
            case "agent.custom_tool_use":
                answer_call(event)
            case "session.status_idle" if event.stop_reason.type != "requires_action":
                break
```

Such a loop has limits. It doesn't handle dropped streams or restarts, and it doesn't answer confirmations for built-in or MCP tools. If a call closes while someone is approving it, such as after an interrupt or another client's denial, the tool still runs. For production in Python, TypeScript, or Go, consider the SDK's tool runners, which reconnect for you.